**`toolUseId` on `ToolResultBlockParam`**

`toolUseId` links a tool result to the `tool_use` block, Claude's request for a tool, that it answers. The example Kotlin client for the Model Context Protocol (MCP, protocol version 2025-11-25) sets it to `toolUse.id()` on every result and wraps the built parameter in `ContentBlockParam.ofToolResult`. Carrying the `id` this way keeps the conversation valid for the next call to Claude. Here `result` is the value returned by `mcp.callTool`.

```kotlin
ContentBlockParam.ofToolResult(
    ToolResultBlockParam.builder()
        .toolUseId(toolUse.id())
        .content(result.content.filterIsInstance<TextContent>().joinToString("\n") { it.text })
        .apply { if (result.isError == true) isError(true) }
        .build(),
)
```